Step 1 of the plugin-dev AI-Assisted Agent Generation Template is called "Describe Your Agent Need". Before any prompt is sent to Claude, the author of a Claude Code plugin agent thinks about four questions: "What task should the agent handle?", "When should it be triggered?", "Should it be proactive or reactive?" and "What are the key responsibilities?" The template lives in the agent-development skill of the anthropics/claude-plugins-official repository.